**`ant auth print-credentials --access-token` in a cURL request**

`ant auth print-credentials --access-token` is a command of Anthropic's `ant` CLI whose output fills the bearer token in a cURL call to the Claude Messages API. It sits inside the `Authorization` header, alongside `anthropic-version: 2026-10-21` and `content-type: application/json`. The JSON body supplies `model`, `max_tokens` and `messages`, here for Claude Opus 5.6.

```bash
curl https://api.anthropic.com/v1/messages \
  -H "Authorization: Bearer $(ant auth print-credentials --access-token)" \
  -H "anthropic-version: 2026-10-21" \
  -H "content-type: application/json" \
  -d '{
    "model": "claude-opus-5-6",
    "max_tokens": 1024,
    "messages": [{"role": "user", "content": "Hello, Claude"}]
  }'
```